**Credential values with `%25` or a trailing `%2`**

A credential value that includes `%25`, or that finishes with `%2`, may have been readable by sandbox code under an earlier release of self-hosted Claude Managed Agents. This applies if you use the egress gateway, and it concerns `environment_variable` credentials. Order matters for the fix: upgrade all of your egress gateways first and issue new values second, because a value replaced sooner could be exposed the same way.